**Briefing: Claude Fable 5 on Hebbia's finance benchmark (reported July 13, 2026)**

*Who ran the tests.* Joe Renner, a researcher on the applied AI team at Hebbia, a company that builds research and diligence software for financial professionals, runs each new Claude model against the company's benchmark. The benchmark is a battery of tests that replicate key use cases of finance knowledge workers.

*The two tests reported.* The first covers question answering and citation finding over financial documents. The second goes through Hebbia's agent system, using the tools that its chat product uses, and poses the kind of open-ended, multi-source analysis that a customer actually performs.

*Headline result.* Claude Fable 5 cleared both tests by the widest margin Renner had measured. Its accuracy gain was the biggest that Hebbia's research team had recorded.

*Question answering and citations.* Accuracy over financial documents improved by about 20% in relative terms, which was the best Renner had seen from any new model. Citation match did not move with it and held roughly steady. Renner's belief is that the gain comes from Claude Fable 5 having a better understanding of the evidence it finds.

*Agent run.* Given a multi-part request, Claude Fable 5 held every part at once, answered all of them, and cited each answer back to its source. It tracked complex queries that prior models kept dropping.

*Reading the numbers.* The figure of about 20% is a relative gain, it applies to the question-answering and citation test, and it comes from Hebbia's own testing.